**Timeline: the signing secret of an Anthropic organization webhook endpoint**

An organization webhook endpoint is an HTTPS URL, belonging to an Anthropic organization and not to any one of its workspaces, that is sent a signed request for every event it subscribes to. The public beta Anthropic Terraform provider (`anthropics/anthropic`) describes it with the `anthropic_beta_organization_webhook` data source. The receiver needs the endpoint's signing secret to verify deliveries, and that secret follows this sequence.

**1. The endpoint is created.** Deliveries can begin from this moment. The signing secret is not an attribute of `anthropic_beta_organization_webhook`, so Terraform does not store it.

**2. The gap.** Requests may already be arriving, but the receiver has no way to verify them. This lasts until the secret has been both regenerated and stored.

**3. The secret is regenerated.** This step uses the API. The user calls the following path, filling in the resource's `id`:

```
POST /v1/organizations/webhooks/{webhook_endpoint_id}/regenerate_signing_secret
```

**4. The value is stored.** The call returns the secret, and the user stores that value. Only once it is stored can the receiver verify deliveries.

**5. A replacement, if one happens.** Replacing the endpoint creates a new endpoint, and the new endpoint has a new secret. Steps 3 and 4 have to be carried out again after every replacement.